A management consultant is preparing for a client meeting and wants to learn more about other companies and the people they employ. She already works in Claude and wonders whether something on its marketplace covers this kind of research.

Aura is a plugin listed on the Claude marketplace, at claude.com/marketplace/plugins/aura. Its listing sums it up in one line: "Company intelligence & workforce analytics". Those two areas match the consultant's two needs, since company intelligence concerns information about businesses and workforce analytics concerns figures about their employees.

To get the plugin, she opens the Aura page on the Claude marketplace and selects the "Add to Claude" link, which opens in a new tab.